Luis coordinates training at a public library. Teachers, shop owners, artists and students all ask him for AI lessons, and a single generic handout satisfies none of them.

Claude Academy has a group called "AI Fluency, for your world", with a separate course for each audience:

- For builders: 9 lessons
- For creative work: 8 lessons
- For educators: 4 lessons
- For pK–12 educators: 10 lessons
- For pK–12 Train the Trainer: 4 lessons
- For facilitators: 7 lessons
- For nonprofits: 9 lessons
- For small businesses: 8 lessons
- For students: 5 lessons

Every course in the group lists 1 quiz, with one exception: pK–12 Train the Trainer lists none. At academy.claude.com/courses, Luis can match the shop owners to the small business course, the artists to creative work, and the teachers to either educator course.